Choosing between a Linux VM and a Kubernetes pod comes down to two questions, answered before a key is stored in a Secret. Can anything else read the proxy's secrets? Can anything else change the proxy? Only when both answers are a confirmed no is a pod suitable for Claude Code's self-hosted Agent Proxy, a public beta. With any doubt on either point, the VM is the right host, and the Agent Proxy key stays out of the cluster.